# Spend limit events in the Compliance API activity feed

Claude's Compliance API lists an organization's activities at `GET /v1/compliance/activities`. Three of its activity types follow an org-level spend limit from beginning to end.

**Creation.** A `platform_spend_limit_created` activity appears when an org-level fixed-dollar spend limit is set up. Its threshold is stored in `limit_usd`, and the unit is USD cents even though the name suggests dollars. A value of `250000` therefore describes a limit of $2,500, and reading it as $250,000 would be wrong by a factor of one hundred.

**Change.** One activity type, `platform_spend_limit_updated`, covers three different occasions: the amount of the limit was changed, the limit was snoozed, or an existing snooze was removed. A snoozed limit is one that is being ignored, and the boolean `ignore` field reports whether that is the case. When the event records a new amount, `ignore` is left unset.

**Removal.** When an org-level spend limit is taken away, the feed records `platform_spend_limit_deleted`.

All three types can carry `request_source`, an optional field that tells where the change was made:

| Value | Meaning |
|---|---|
| `"console"` | The change was made in the Claude Console |
| `"admin_api"` | The change came through the Admin API |
| `"unspecified"` | Neither of the two is named |

Because the field is optional and nullable, a consumer of the feed has to handle events in which it is missing or `null`. `request_source` names the channel for the change, while the separate `actor` field on each activity describes who acted.